**Delegation in the 4D Framework: is that just handing tasks to an AI?**

Handing over tasks is only one of its three parts. Delegation is one of the four Ds of the AI Fluency Framework, alongside Description, Discernment and Diligence, and Claude Academy's AI Fluency for Students course lists three components for it: problem awareness, platform awareness and task delegation. The part that you have in mind is task delegation. The other two are forms of awareness, one of the problem and one of the platform. A student who applies Delegation to an AI interaction should therefore account for all three components.